A token set in `ANTHROPIC_CUSTOM_HEADERS` shows up unmasked when the Anthropic CLI (`ant`) traces its HTTP traffic. The same is true of response headers and of bodies in both directions, including prompts, uploaded files and vault secrets. Masking covers just a fixed set of request headers, among them `Authorization`, `X-Api-Key` and `Cookie`. The trace comes from the `--debug` flag and goes to stderr, so review it before anyone else sees it.

```sh
ant beta:agents retrieve --agent-id agent_01... --format json --debug 2> trace.txt
```